To save a few minutes when setting up a new desktop, Oleg copied the `.credentials.json` file from his laptop so that Claude Code would already be signed in on both computers. Since then he has kept seeing `Login expired`.

That file is a form of Claude Code's saved login, and a copied login is one of the things to check when `Login expired` keeps appearing. The fix has two parts. Oleg runs `/login` in Claude Code on each machine, once on the laptop and once on the desktop. He also stops copying the saved login between machines, whether as `.credentials.json` or in any other form, and signs in with `/login` on any further computer he sets up.